**Q: I keep seeing "Haiku 5.5" mentioned. What is it, and what do I put in the model field if I want to try it?**

Claude Haiku 5.5 is the model that Anthropic announced as its new small model. Anthropic described it as "cheaper, faster, and more capable than any small model we've shipped before," so the comparison is with the company's own earlier small models. The API model ID is `claude-haiku-5-5`, written with hyphens rather than a decimal point, and that is the value to set as the model in a Messages API request. If you are swapping it into code written for Claude Haiku 4.5, test before you ship, because Anthropic warns that such code can break on Claude Haiku 5.5.